The data-consolidate skill in the Claude for Manufacturing plugin puts Class 7, the date-window mismatch, at the front of its checks: its reference says "Check this first." A date-window mismatch is the case where two datasets cover different date ranges. The skill also applies a rule from the plugin's shared file `absent-is-not-zero.md`, referenced as `../../../shared/absent-is-not-zero.md`: when the coverage windows of two datasets do not overlap meaningfully, Claude is told not to join them at all.